A `400` response while marking an end customer as eligible for zero data retention through `POST /v1/user_profiles/{id}` on the Claude API (beta `platform-efs-attestation-2026-11-05`) has several possible causes, and one concerns the list version sent. In that case the remedy has two parts: redo the match against the newest eligibility list version, and send that version's ID in the mark. The cause is that Anthropic can retire versions, and it rejects the ID of a retired version.